Groups in Claude centralized management (in beta on Enterprise plans) are collections of users who share the same roles. They live at the parent organization, so a single group can be given roles in any child organization beneath it. Child organization admins assign those roles inside their own organization. Group availability, which will let the parent choose which child organizations see and use each group, isn't available yet; until it is, every Enterprise child organization admin can see every group under the parent.